**How to run a Cowork task with prompt injection in mind**

This routine is for members of a Claude Team or Enterprise organization who use Cowork, where Claude performs tasks with access to files and the web. It applies where Chat and Cowork appear as separate options. Prompt injection means an attack in which content that Claude reads tries to redirect its actions, and the chance of it in Cowork is above zero.

1. **Choose the files before starting.** Go through what Claude would be able to reach and leave out files that hold sensitive information. If a task needs a public product description and the same location also holds sensitive material, avoid granting access to the sensitive part.
2. **Decide which sites Claude should visit.** Keep browser and web access to sources you trust. Cowork can open websites in the desktop app's built-in browser or in your own Chrome, and the same advice holds for both.
3. **Pay attention while the task runs.** Monitor Claude's actions and ask whether each one fits the job you assigned. A step that has no evident connection to your request deserves a closer look.
4. **Speak up without delay.** When Claude's behavior looks suspicious, report it immediately. Do not wait for the task to finish or for the behavior to repeat.

The first two steps narrow what an attack could reach and where it could come from. The last two cover the case in which something gets through anyway.